A platform engineer built a small internal service that hands out model tokens lasting a week to anyone who types a password. Its signing key sits in a shared configuration folder. His employer holds Red Team Access in Anthropic's Cyber Verification Program.

Such a service counts as a customer-operated credential system, and Red Team Access and Specialized Access set the same rules for it. Credentials that the customer's own systems issue must expire within 12 hours. People may receive them only after phishing-resistant multi-factor authentication, and services only after presenting a verified workload identity. No static credential may remain on endpoints, in source code, or in shared stores. The keys and secrets that can issue model credentials belong in a secrets manager or key management service with access logging, so the signing key has to leave the shared folder.